List Workspaces, an endpoint of the Claude Admin API, is one of two places to look up a workspace ID such as `wrkspc_01AbCdEfGhJkLmNpQrStUvWx`. Its results leave out the default workspace unless you pass `include_default=true`. The other place is the Workspaces page in the Claude Console at `platform.claude.com/settings/workspaces`, where the **ID** column holds the value and the default workspace is listed with the rest.